Fixed output is one reason that Claude Platform treats an offering built on Claude as non-promptable instead of promptable. A shopper who browses a catalog only reads text generated from the developer's own product data. A person who submits a transaction only receives one of the categories on a list the developer defined. These two typical products, product descriptions and expense categorization, are the platform's examples of offerings that are non-promptable for that reason.